"It's already in a vault, so can it stay?" For a Claude API key that a `limited` cloud sandbox can use in the Claude Managed Agents beta, the answer is no. Ownership by your own organization, meaning the one running the session, doesn't change that answer, and neither does ownership by an organization you have added as trusted. Such a key should come out along with keys found in files, repositories, agent prompts, and deployments, once its remaining Claude API calls run elsewhere. Storage as a vault credential is no reason to keep it.